Guardrails for a non-promptable Claude offering, meaning an offering with limits that the product enforces, come in three groups. The first group limits output, for example by returning your own data instead of free text. The second limits instructions, for example by keeping end customers from changing the system prompt. The third keeps those limits working, through screening, workaround checks, testing, monitoring and fixing gaps.